**Turning reasoning up on a budgeted agent: what else must change**

Moving an agent from `high` effort to `xhigh` or `max` is a moment to recheck its per-request generation limit. Effort governs how deeply Claude reasons about each step, and at those two levels every individual request needs space for thinking as well as for acting. The advisory task budget (Claude Messages API beta, header `task-budgets-2026-03-13`, supported models including Claude Opus 5.6) covers the loop as a whole and does not provide that space. The value to raise is `max_tokens`, to 64k or higher.